**Confirmation order for `/ide`, `/clear`, `/compact` and `/rewind`**

The `/ide` question about stopping auto-connect, and the questions for `/clear`, `/compact` or `/rewind` in a subagent's view, were reordered in Claude Code 2.1.331. Yes is now listed first. The starting selection did not change and remains on No. As a result, the changelog notes, the key sequence Down then Enter now answers No.